After clicking "Export data" in Claude's Settings > Privacy, a user may wait a short while before anything arrives, since the file has to be generated. The place to look is the inbox of the address tied to the account. Downloading requires being signed in to that same Claude account. The emailed message carries the download link for the Claude data export.